Someone who wants to give Claude an XLSX spreadsheet has one prerequisite to meet: the account must have code execution and file creation turned on. That condition applies only to XLSX. The other document formats that Claude can work with are JSON, EPUB, RTF, ODT, HTML, TXT, CSV, DOCX and PDF, so a report in DOCX, a book in EPUB or a data table in CSV can all be attached.